**Two hosts, two different memory mount errors. Same fix?**

*Our Managed Agents self-hosted workers fail on both machines. One logs `something already exists at the memory store's path`, the other `cannot create the memory store's folder`. Can I just fix permissions everywhere?*

Permissions solve only the second one. There, the worker user can't create directories under `/mnt/memory`, so make that path writable:

```bash
mkdir -p /mnt/memory && chown <worker-user> /mnt/memory
```

The first error comes from a directory that a killed worker left behind. Remove the directory named in the log, knowing that any edits in it that hadn't synced to the memory store are lost. After either repair, send `user.interrupt` to the affected sessions so their work is re-queued and the mount is retried.